When a tool's JSON Schema uses `pattern`, the Claude API may skip checking the tool's sample inputs, so a sample that violates the schema can go through without an error. This is one example of a wider gap: a 400 is the usual response to an invalid sample, not a guaranteed one. Developers close the gap in their own code by validating every entry of `input_examples` against the tool's `input_schema`.